**Can an employee reach restricted data through Claude?**

A staff member blocked from certain records in QuickBooks gains no extra view by asking Claude for them. Claude's reach in every connected tool stops where that person's account stops, so access rules a business has already set keep applying. This is how data access works with the Small Business plugin, the bundle of skills and connectors that Claude offers on Pro, Max, Ultra, Team and Enterprise plans.